One seat is the smallest purchase a research group can make to get built-in plugins for research databases, shared projects and file creation under Anthropic's promotional offer for scientists. The same subscription brings Claude Science, Code and Cowork, along with single sign-on and central billing and administration. These are the full contents of Claude Team, and Anthropic provides all of them in the Claude Team plan for scientists.